# Troubleshooting: "Our Claude Console organization has ZDR, so are our Foundry calls covered?"

**Situation.** A team has zero data retention (ZDR) on its Claude Console organization. It starts calling Claude through Microsoft Foundry and assumes that the same arrangement follows.

**Cause of the confusion.** Console and Foundry retention are configured separately. The data retention settings of a Claude Console organization have no effect on calls made through Foundry, and that includes every kind of ZDR. For Foundry traffic, Anthropic decides what it retains one Azure subscription at a time.

**What is true by default.** Legacy zero data retention (Legacy ZDR), an Anthropic data handling arrangement that is available on Foundry, is off for a subscription unless Anthropic has turned it on there. A second subscription doesn't inherit ZDR from the first.

**Resolution.**

- Find out which Azure subscription the Foundry calls go to.
- Ask your Microsoft seller or your Anthropic account team what retention settings that subscription has.
- If you want Legacy ZDR there, request it through either of the same two contacts. It is open to eligible customers on Hosted on Azure and on Hosted on Anthropic, subject to Anthropic's approval.

**A related mix-up.** The Console also isn't the place to set up Covered Models for Foundry. Those models require 30-day data retention unless you qualify to use them with zero data retention. To use them on Foundry with 30-day retention, skip the Claude Console steps and follow the support article "Data retention practices for Covered Models" on support.claude.com.